**Vercel sandboxes for Claude Managed Agents**

Vercel sandboxes, a supported option for Claude Managed Agents, combine VM security, VPC peering and bring your own cloud with millisecond startup time, according to Anthropic's May 19, 2026 announcement. Responsibilities are divided: Managed Agents handles the model, tools and session state, while the Vercel Sandbox firewall injects credentials at the network boundary. As a result, the credentials never enter the sandbox.